When a script or CI/CD pipeline needs to send notifications into Zoom Team Chat, or when messages should be automated as a user, a developer has two Zoom APIs to choose between: a user-level one and a bot-level one. For both jobs, `build-zoom-team-chat-app`, the Team Chat skill of the Zoom plugin in Anthropic's knowledge-work-plugins GitHub repository, recommends the user-level Team Chat API.